A portfolio manager skims the weekly briefing slide in two minutes, but when one deal catches his eye he wants the full record without searching for it. The slide produced by the funding-digest skill in the S&P Global plugin, part of Anthropic's anthropics/financial-services repository, is laid out for that habit. It is a single PPTX slide holding three kinds of content: key takeaways, valuation data and Capital IQ deal links.

Capital IQ is the S&P Global data the skill draws on, and each deal on the slide links back to its Capital IQ profile. The stated purpose of the links is quick drill-down. The manager reads the takeaways, checks the valuation figures, and clicks through to the profile of any round he wants to examine in detail.